**Adding five hours without overwriting forty**

A catering owner remembers an extra event and says, "give Maria five more hours." Maria already has 40 hours on the Gusto payroll being prepared.

According to the payroll-prep skill in Anthropic's small-business plugin, values sent to Gusto's `update_payroll` tool replace what is there and do not add to it. Sending 5 would therefore set the value to 5. The skill has Claude send Maria's new total, and show the change to the owner first as "40 → 45".

The skill notes a second detail of the same tool. If a payroll's roster is not yet materialized, meaning its list of people hasn't been populated, it takes one empty `update_payroll` call to populate it before the real call. For the caterer, that empty call would come first when needed, followed by the call carrying Maria's 45 hours.